Organizations with Claude Team or Claude Enterprise accounts gained general access to a bug-reviewing feature that had until then been in research preview. Anthropic said reviews had become about 3x faster with this release, and that each repository could now carry its own review level. The feature is Code Review, which an admin turns on in Claude Code settings, and Anthropic announced the change in its changelog under the title "Code Review is now generally available."